A junior employment lawyer is preparing for her company's first hires in an unfamiliar country and hopes to look up the local rules in a ready-made table. The `international-expansion` skill in the employment-legal plugin of Anthropic's claude-for-legal repository deliberately holds no such table. It contains no country-specific employment law.

The skill gives its reason: the substantive rules change frequently, and they vary by role, headcount and industry. For that reason it routes every country through an outside-counsel briefing instead of relying on a stored reference. What the lawyer gets is a briefing request that walks outside counsel through the country-specific issues, and the local law comes from those lawyers. The skill's intake also asks whether the company already has outside employment counsel in the country.